**Q: I thought the Eksplane plugin only worked once the platform was already installed. Is that so?**

It isn't. The Eksplane plugin for Claude includes a skill named setup, which installs the Eksplane AWS/EKS platform from a fresh checkout. According to the Claude marketplace listing, setup covers the account prerequisites, the cluster configuration, the network, the bastion and the private cluster. It is the skill to use when someone wants to set up or install the platform. The skill that expects an existing cluster is add-environment, which adds an environment such as dev, staging or prod to it.